Finding a receipt in a Zoho Books month-end close follows a set order: the document itself, then the folder scan, then a question to the owner. The month-end-prep skill of Anthropic's Small Business plugin applies this order to invoices and expenses above the attention threshold. If the document already has a file, Claude writes "receipt on file (Zoho Books)". The fallbacks come into play only when the first check returns `false` instead of `true`, and that check reads the field `has_attachment`.